Each morning before his first meeting, Kofi, a media buyer for a travel company, needs to know whether any ads stopped running overnight and whether campaigns drawing on one pooled budget are spending it too fast.

The HireOtto Marketing Skills plugin has a skill for that routine: `google-ads-daily-ops`. It checks four things in Google Ads: delivery interruptions, spend changes, serving diagnostics and shared-budget pacing. It is meant for daily or short-period operational reviews.

Kofi's two worries map directly onto it. Ads that stopped running fall under delivery interruptions and serving diagnostics, and the pooled budget falls under shared-budget pacing. Google Ads data comes in through HireOtto's hosted connector at googleads.hireotto.com, so the morning check runs on live authorized data.